A red flag catches Adaeze's eye while she reviews her publishing company's skills in Claude's Enterprise organization: the safety check on a new copyediting skill didn't come back clean. She wants to know why, and whether she can have it checked again.

The security scan result and its cause appear on the item's page in **Organization settings**, on Team and Enterprise plans. Adaeze opens the **Inventory** tab of **Plugins & skills**, or the **Plugins** page, and selects the skill's row. When a plugin's or skill's scan warns, fails, or couldn't run, a notice on that page gives the result and the reason. To run the scan another time, she opens the menu on the item's page and selects **Retry scan**. The scan itself is turned on by the **Skill and plugin security scanning** switch on the **Policy** tab.